SEP-2149, titled "MCP Group Governance and Charter Template," is a Process-type SEP for the Model Context Protocol (MCP), created on 2025-01-15 and now in Final status. It sets governance rules for MCP's Working Groups and Interest Groups. For decision-making, it names lazy consensus as the default method. Voting is not the normal route: SEP-2149 keeps it for decisions that are contested or high-impact. As a Final SEP, it is preserved as a historical record of the design as accepted.